# Code review: a Claude model comparison config

A teammate wants to cut Claude API costs and proposes comparing these configurations in a Python eval harness. Each tuple pairs a model constant with an `effort` level, the parameter that scales thinking and tool-use tokens. In this harness, `None` means that no level is sent.

```python
configs = [
    (SONNET, None),   # rely on the default
    (HAIKU, "low"),   # Haiku 4.5
]
```

**Comment 1: the Sonnet row hides its effort level.** Defaults are not uniform across Claude models. The Opus and Sonnet models in the Claude Cookbook's August 9, 2026 cost optimization guide default to `high`, but a comparison should name the level at each step instead of depending on that.

**Comment 2: the Haiku row sets something the model does not take.** Haiku 4.5 has no `effort` parameter. According to the same guide, Opus and Sonnet accept the range from `low` to `max`, with `medium`, `high` and `xhigh` in between.

```python
configs = [
    (SONNET, "high"),
    (SONNET, "medium"),
    (SONNET, "low"),
    (HAIKU, None),
]
```

**Comment 3: the plan to disable thinking may not be available.** The pull request description suggests turning thinking off to save tokens. Some Claude models do not allow that at all, and on those models `effort` is the main way to control reasoning spend.

**Comment 4: one candidate is missing.** The description says that production is a model generation behind. Add rows for the newer model at reduced `effort`. Upgrading and lowering effort can be the cheapest move, and it should be measured before the team commits to a lower tier.